When a customer on Claude Platform leaves Enterprise Frontier Safeguards (EFS) but will be served with zero data retention (ZDR), the platform reroutes their traffic away from EFS and stops there. It skips the removal step that other departing customers go through. The reason is that ZDR relies on the very thing that step would take away, the eligibility mark on the user profile, which is the same mark for EFS and ZDR.